Tomás is on his first on-call rotation. Claude has posted in the team channel that a cluster of failures may deserve formal handling, and he wonders whether the outage is now officially open or whether he still has to act.

He has to act. Under the `ONCALL.md` policy template in Anthropic's On-Call Kit, an incident exists when a human declares one. Claude may propose that something deserves an incident, but it never declares one itself.

The method of declaring is a value that each team fills in. The template offers two examples: start a thread in the channel beginning "🔴 INC:", or "tag the pager incident ci-infra". Whichever method the team picks must match the `incidents` binding in `STACK.md`, the generated file that maps each capability to the tool the channel has connected. If Tomás agrees with the proposal, he declares by his team's method.